# Design note: what fills the context window of a Claude Agent SDK session

The context window is the total amount of information available to Claude during a session of the Claude Agent SDK (Python or TypeScript). It is never reset between the turns of that session. The system prompt, tool definitions, conversation history, tool inputs and tool outputs all pile up in it.

**Content present from the start**

- The system prompt is in every request, at a small fixed cost.
- CLAUDE.md files, which hold persistent instructions, load at session start through `settingSources`. Their content then appears in every request.
- Definitions of core built-in tools such as Bash, Read and Edit are sent with every request.
- Skill descriptions load at session start through setting sources, as short summaries only.

**Content that arrives on demand**

- A skill's full content enters the context only when the skill is invoked.
- Definitions of MCP tools and of the other built-in tools are deferred by default by tool search, which finds and loads tools as they are needed. Certain tool search configuration cases load every schema upfront instead.

**Content that grows**

Conversation history expands with each turn. Reading one big file, or running one command with verbose output, can take thousands of tokens in a single turn. A long session with many tool calls therefore carries far more context than a short one.

**Caching**

The SDK automatically prompt-caches the parts that stay the same across turns, namely the system prompt, tool definitions and CLAUDE.md. Repeated prefixes cost less and add less latency as a result.